**Knowing when a streamed message is complete in Ruby**

Inside a `stream.each` loop, code may need to act at the moment the whole `Message` has been assembled from the streamed pieces. The Anthropic Ruby SDK signals that moment on a `MessageStream` with a dedicated event whose `message` accessor gives the complete object. The event class to look for is `Anthropic::Streaming::MessageStopEvent`.

```ruby
# stream comes from client.messages.stream
stream.each do |event|
  puts(event.message.to_json) if event.is_a?(Anthropic::Streaming::MessageStopEvent)
end
```